**Converting Claude API image code to PDF code: four changes**

Adapting Python image-processing code for the Claude API so that it sends PDFs involves four edits. The file extension changes from `.png` to `.pdf`. The block type changes from `"image"` to `"document"`. The media type changes from `"image/png"` to `"application/pdf"`. The variable `image_bytes` is renamed `file_bytes`, an edit made only for clarity. The result:

```python
import base64

with open("earth.pdf", "rb") as f:
    file_bytes = base64.standard_b64encode(f.read()).decode("utf-8")

block = {
    "type": "document",
    "source": {"type": "base64", "media_type": "application/pdf", "data": file_bytes},
}
```